The Claude Fable limit is reached once 50% of the weekly usage limits have been spent on Fable models (Fable 5.2, Fable 5.1, or Fable 5). It exists on Max, Ultra, premium seats on Team plans, and premium seats on seat-based Enterprise plans. At that point two paths remain. The user can continue with Fable models by paying with usage credits, which cover usage beyond what the plan includes, or can move to another Claude model and keep working within the plan's usage limits.